A board-game publisher has been pasting long signed cURL commands to get rulebook rewrites from Claude on Amazon Bedrock, and the editor wants something shorter to type. The latest version of the `ant` CLI can reach the `bedrock-runtime` endpoint once it knows the region, either from the variable `ANTHROPIC_BEDROCK_REGION` or from the flag `--bedrock-region`:

```bash
ANTHROPIC_BEDROCK_REGION=us-west-2 ant messages create \
  --model global.anthropic.claude-opus-5-6 \
  --max-tokens 1024 \
  --message '{role: user, content: "Simplify this setup rule"}'
```

Several settings outrank the region and can route the request somewhere other than Bedrock, so they should stay unset: `ANTHROPIC_API_KEY`, `ANTHROPIC_AUTH_TOKEN`, an `ant` profile chosen with `--profile` or `ANTHROPIC_PROFILE`, Workload Identity Federation variables, and settings for other cloud platforms. Because Claude Opus 5.6 is a Covered Model, the publisher's AWS account also has to meet its data retention requirement first.